**An empty `enabled_events` list in an update**

`"enabled_events": []` in an update to an organization webhook endpoint (Claude API, beta) doesn't clear the endpoint's event types; it keeps the ones it already had. A list with values behaves differently, replacing the endpoint's whole list. To stop deliveries, either delete the endpoint or send this body to `POST /v1/organizations/webhooks/{webhook_endpoint_id}` in the Admin API:

```json
{
  "state": "disabled"
}
```